**Q: Session creation returns 400 in Claude Managed Agents. Environment is `limited` networking, and `web_search` has an `allowed_domains` list. What's conflicting?**

A likely cause is a mismatch between your two lists. Under `limited` networking, every entry in an enabled web tool's `allowed_domains` has to fall within the environment's `allowed_hosts`. If one doesn't, creating the session fails with a 400 error. A session update that adds such an entry is rejected the same way.

There are two fixes. Add the host to `allowed_hosts` if the agent needs it, which also opens it to the sandbox, or drop the entry from `allowed_domains`. Check subdomains closely when comparing: an `allowed_hosts` entry means one exact host unless it begins with `*.`.